**Shape of an `input_transformations` entry**

`input_transformations` is a response array holding entries with `type`, `path`, and `reason` fields. The Claude API places it beside `usage` when the request sends the `thinking-binding-controls-2026-08-01` beta header to a model that supports thinking:

```json
{
  "input_transformations": [
    {
      "type": "thinking_dropped",
      "path": "messages.1.content.0",
      "reason": "prefix_binding_mismatch"
    }
  ]
}
```

It's empty when nothing was dropped and nothing invalid was let through. Ignore any entry with a `type` or `reason` you don't recognize.